Three tickets reach Ahmed's IT help desk in one morning. Employees at the insurer, which uses Claude on the Enterprise plan, say they want to give Claude the company's colors and fonts, yet the option isn't in the message box's + menu.

They are looking for Design system, the beta feature that teaches Claude a brand. When it doesn't appear, the first thing to check is an organization setting. On Team and Enterprise plans, owners control the Design systems template, found under Organization settings > Artifacts. On Enterprise it starts switched off, which fits what Ahmed's colleagues are reporting. Ahmed needs an owner of the organization to open Organization settings > Artifacts and switch the template on. Besides Team and Enterprise, the beta covers the Pro, Max and Ultra plans. Design systems aren't available on the Free plan.